**Decision guide: the Motion plugin for Claude or the Motion app?**

Someone who works with videos in Motion has two places to go. One is the Motion app at https://motion.so. The other is the Motion plugin, which appears in the Claude marketplace on claude.com. The choice depends on whether the task is to look at something that exists or to produce or alter a video.

| Task | Where it is done |
|---|---|
| Look through existing Motion chats | The plugin supports this |
| Read the messages in a chat | The plugin supports this |
| See the status of an existing job | The plugin supports this |
| Fetch a saved video export with a fresh download link | The plugin supports this |
| Create a video | Only in the Motion app |
| Edit a video | Only in the Motion app |

**Two sample cases**

A user who wants to reread an earlier Motion chat and then download a video export that was already saved can do both through the plugin. Reading messages and retrieving saved exports are among its listed abilities, and the export arrives with a fresh download link.

A user who reviews that export and decides that the video needs a change has to switch to the app, because editing, like creation, happens only at https://motion.so.

**Tool reference**

The plugin's marketplace listing names eight tools, in this order:

1. `get_chat`
2. `get_chat_export`
3. `get_motion_features`
4. `get_session_status`
5. `job_status`
6. `list_chat_exports`
7. `list_chat_messages`
8. `list_chats`